**Changing the model list in the middle of a workday**

Farid administers Claude Desktop for a logistics company's third-party (3P) deployment. He has always edited the model list at night and asked staff to restart the app. Today he must remove a model at noon, while a colleague's long task is using it.

He can make the edit now. Claude Desktop v20.12914.0 (2026-12-31) changed `inferenceModels`, the setting that holds the model list, so that a changed list reaches a running Claude Desktop without a restart. The exception is when a setting that needs a restart changes too, so Farid edits only the list.

His colleague's task is unaffected. Running work keeps its model until it ends, even if that model was taken off the list. The removed model can therefore remain in use until such work finishes.